**Q: For PHI on Claude in Microsoft Foundry, I was planning to stack HIPAA readiness and Legacy ZDR. Both required, yes?**

Only one of them. If your organization handles protected health information (PHI), HIPAA readiness is the arrangement to use, and you don't also need legacy zero data retention (Legacy ZDR).

HIPAA readiness has limits that you need to plan around. It doesn't cover Claude Code through Microsoft Foundry, so keep PHI out of Claude Code sessions that run through Foundry. Other exclusions exist as well. Read Anthropic's list of what HIPAA readiness does not cover before you send any PHI.